One static system text serves the different ways of running a commerce-agents shopping or merchant agent. In the hosted manifests it appears as `system.md`, and `scripts/check.py` checks that copy against the builder. In the other case, caching is left to the SDK, which receives the same static text plus `SKILL_TOOL_ADAPTER` and the same contracts; that arrangement describes the repository's Agent SDK runtimes.